**No logs after handler init: a role mismatch**

Zero log entries after the initial handler init is the symptom of a container that started and crashed silently in Anthropic's riv2025-long-horizon-coding-agent-demo repository, the archived Long-Horizon Coding Agent Demo. It lacked access to Secrets Manager, SSM and CloudWatch because its IAM policies landed on the auto-created `AmazonBedrockAgentCoreSDKRuntime-*` role. That happens when CDK is deployed with an incorrect `agentCoreRoleName`. Running `make deploy-infra`, which the onboarding guide says to use every time, supplies the right defaults for the intended execution role, `claude-code-agentcore-role`.